Set Up Slack Channel works even in a workspace that your organization owns only through a Slack Enterprise Grid and that isn't set up yet. In the Claude Tag API (beta, Claude Enterprise only), that request also sets the workspace up, with no settings. Before then, three requests about such a workspace return `404`: filtering List Slack Workspaces by its Slack ID, listing its channels, and looking up a channel in it that isn't set up. An Enterprise Grid is Slack's grouping of several workspaces under one company.